**What connecting tools changes for each HR task**

Offer drafting runs on manually supplied details, and gains auto-fill from an HRIS (human resources information system) and an ATS (applicant tracking system). Onboarding checklists start from a described process, with templates coming from an HRIS and a knowledge base. Performance reviews take manual input or HRIS review history. Policy lookup uses pasted handbook content or a knowledge base. Comp analysis accepts a CSV or described bands, or a compensation data MCP. People reports use uploaded data or live HRIS data. No integration is required, since all commands and skills in Anthropic's HR Plugin work standalone and treat these MCP connectors as additions.